**Q: In the initiating-coverage skill, once Claude has made the mandatory charts, everything else in Task 4 is optional, correct?**

No. The mandatory charts are only part of a required set of 25. Step 4 of Task 4 (Chart Generation) in the initiating-coverage skill, from the equity-research plugin in Anthropic's financial-services repository, tells Claude to complete those 25 required charts by creating all the remaining ones on the required list after the mandatory ones are done. Each required chart has a specific purpose in Task 5.

The skill sorts the required charts into six groups: Investment Summary, Financial Performance, Company 101, Competitive & Market, Scenario Analysis and Valuation. The charts that really are optional appear on a separate list in Step 4B.